Generating JWTs (signed JSON Web Tokens), logging sessions and tracking agents are jobs for a server that the developer supplies. Viewing a form, sharing a PIN and receiving help happen in the customer's browser, while seeing the customer, giving guidance and drawing annotations happen on the support agent's side, with a sync link between those two. Together, the auth server, the customer browser and the support agent form the three-part design in the customer support co-browsing guide of the Zoom plugin, found in anthropics/knowledge-work-plugins.